Editing pyproject.toml by hand is off limits for anyone contributing to the anthropics/claude-cookbooks repository. A contributor who needs another package runs `uv add <package>` or `uv add --dev <package>` instead of opening that file. The instruction appears among the Key Rules of the Claude Cookbooks CLAUDE.md, under the heading Dependencies.